`auth` is a nested object in the credential returned by Archive a Credential, a beta endpoint of the Claude API. In the example response it has two fields: `type`, set to `static_bearer`, and `mcp_server_url`, set to the address of an MCP server. The secret itself is absent, because sensitive fields are never returned in responses.

```json
"auth": {
  "mcp_server_url": "https://example-server.modelcontextprotocol.io/sse",
  "type": "static_bearer"
}
```